Lex, an AI-powered writing platform founded by Nathan Baschez, chose Claude as its primary AI model after experimenting with various large language models. Anthropic's case study of the company gives three reasons for the decision: Claude's tone, its cost and the quality of its output. Lex uses Claude to help writers improve their content.